**Briefing: "The Founder's Playbook: Building an AI-Native Startup"**

"The Founder's Playbook: Building an AI-Native Startup" is a guide published on claude.com, listed as an 85-minute read. Its opening premise is that "AI is reshaping how startups are built."

**The claims it starts from.** The playbook makes two assertions about present conditions. The first is about who can build software: founders who have never written a line of code, it says, "are shipping production applications today." The second is about company size. A unicorn is a startup valued at a billion dollars or more, and the playbook claims that the lean 10-person version of one "has gone from scrappy underdog story to deliberate plan of action."

**The structure it uses.** The guide calls these conditions "new realities" and remaps the startup journey according to them. It names four core stages of that journey:

1. Idea
2. MVP (minimum viable product)
3. Launch
4. Scale

**What it examines.** Three lines of inquiry run through the four stages. The playbook looks at what a stage is like when AI is core to a company's technical and organizational development. It considers which tools are the right ones for that phase. It also examines how founders who use those tools are compressing timelines.